`BetaUserProfileProgramStatus` gives a user profile's status in a program in the Claude API's beta User Profiles API. A program is a set of capabilities or exemptions that Anthropic approves for the entity a profile represents. The type has three values:

```
BetaUserProfileProgramStatus = "active" or "pending" or "rejected"
```

The type does not fix one meaning for these values. Each program's own `status` field says what they mean in that program.